`sub` and `oid` hold the same value in the JSON Web Token (JWT) that an Azure workload presents to Anthropic for Claude API federation: the object ID of the managed identity. That JWT also carries the Microsoft Entra issuer specific to your tenant. Both facts hold on the managed identity path (VMs, VM Scale Sets, App Service, Functions, Container Apps) and with Entra Workload Identity on Azure Kubernetes Service (AKS). The only difference between the paths is how the workload obtains the token.